**Q: I uploaded a PDF with the Claude Files API in TypeScript. How do I ask for a summary and print it?**

Put a `document` block beside a `text` block in the user content, then print the text blocks of the response. Text files work the same way. Below, `client` is your `Anthropic` client and `uploaded` is the result of `client.files.upload` (SDK 0.119.0 or later, no beta header).

```typescript
const response = await client.messages.create({
  model: "claude-opus-5-6",
  max_tokens: 16000,
  messages: [
    {
      role: "user",
      content: [
        { type: "text", text: "Summarize the key findings in this report." },
        {
          type: "document",
          source: { type: "file", file_id: uploaded.id },
          title: "Q4 Report",
          citations: { enabled: true },
        },
      ],
    },
  ],
});

for (const block of response.content) {
  if (block.type === "text") console.log(block.text);
}
```